**`obj[:prop]` versus `obj => {prop: prop}` in the Anthropic Ruby SDK: same thing?**

No, they differ in reach. Bracket syntax gives access to all fields on a parameter or response object, including unknown ones that the SDK doesn't define. Pattern matching destructures the object's known fields. Both come from `Anthropic::Internal::Type::BaseModel`, the class that all of these objects inherit from.

```ruby
anthropic = Anthropic::Client.new
message = anthropic.messages.create(
  max_tokens: 1024,
  messages: [{role: "user", content: "Hello, Claude"}],
  model: :"claude-opus-5-6"
)

message => {content: content}            # known field
puts(message[:my_undocumented_property]) # unknown field
```

Destructure when you want fields the SDK already models, such as `content`. Reach for brackets when the field might be one that the SDK isn't aware of.